**Do attendees need CRM logins or other third-party API keys for the Claude Agent SDK workshop?**

They don't. Every tool in anthropics/agent-sdk-workshop reads from static JSON mock data stored in the repo. There are no external APIs and no third-party keys, and the Claude API is the only network dependency. That choice removes the top cause of derailed workshops, where half the room is still configuring credentials for some outside service.

For production use you would replace the mock implementations with real integrations. The `@tool` contract from the Python Claude Agent SDK stays the same when you do. The workshop is teaching that pattern, and the JSON data is only scaffolding for it.